**How to import an existing vault into Terraform and later destroy it**

These steps use the `anthropic_beta_vault` resource of the Anthropic Terraform provider, which is in public beta. A vault stores credentials that agents use during sessions.

**1. Describe the vault in a resource block.** The documented sample looks like this, and its label, name and metadata are sample values to replace with your own:

```terraform
resource "anthropic_beta_vault" "example_beta_vault" {
  display_name = "Example vault"
  metadata     = { environment = "production" }
}
```

**2. Import the vault by its ID.** Pass the resource address and the vault ID to `terraform import`. A vault's unique ID has the form `vlt_...`, and it takes the place of `<vault_id>`:

```shell
terraform import anthropic_beta_vault.example_beta_vault '<vault_id>'
```

**3. Know which values you read and do not set.** The resource exposes four read-only String attributes. They are `id`, the RFC 3339 timestamps `created_at` and `updated_at`, and `archived_at`. A null `archived_at` means the vault is not archived, and otherwise it tells when archiving happened.

**4. Turn off protection before destroying or replacing the vault.** The block above omits `deletion_protection`, so its default of `true` applies. With that setting Terraform refuses to destroy or replace the vault, an operation that deletes it. Add the following line to the block and apply that change first:

```terraform
  deletion_protection = false
```

**5. Destroy or replace.** Do this only after the change from step 4 has been applied.